# What accepting the Platform Zero Data Retention terms covers, and what it leaves out

Accepting the **Platform Zero Data Retention terms** is a step toward offering zero data retention (ZDR) to your customers on Claude Platform. The acceptance happens under **Programs** in the Verification Portal, and its reach has defined limits.

## Across organizations

Organizations that are linked in the portal share an acceptance. It's made once, from an organization on the Claude API, and it extends to each linked organization that passes two conditions: the organization isn't HIPAA-ready, and it's set to **Customer use**. One that fails either condition isn't covered. When an organization is on a cloud platform, the Anthropic account team is who to ask to check the **Customer use** setting.

## Who can accept

The accepting person needs to be an admin of each linked organization, with exceptions for three platforms:

* Claude Platform on AWS
* Claude Models on Google Cloud (Anthropic managed)
* Microsoft Foundry

An admin of a Claude API organization therefore doesn't need an admin role in a linked Claude Platform on AWS organization, but does need one in any second linked organization on the Claude API.

## Within workspaces

Coverage by the terms and a workspace's retention setting are different things. A company without Legacy ZDR has standard data retention in its workspaces, and that remains true after acceptance alone. To find out which case applies, view a new workspace's setting on the Data retention page at platform.claude.com/data-controls/retention. A company that lacks Legacy ZDR should ask its account team about getting it before it separates traffic from eligible customers and other traffic.